Dmitri is connecting a mobile app to a travel-planning agent. He started the agent in a container, looked for the port Claude was serving on so his app could connect, and found nothing listening.

That is expected with the Claude Agent SDK. When code calls `query()`, the SDK spawns a `claude` CLI subprocess and talks to it over stdio, and that subprocess does not listen on the network. The network-facing part is Dmitri's own application. He exposes an HTTP or WebSocket port on the container, writes server code that handles client requests on that port, and calls the SDK internally from there. In TypeScript, his request handler would contain a call like this:

```typescript
import { query } from "@anthropic-ai/claude-agent-sdk";

for await (const message of query({
  prompt: "Summarize the files in this directory",
  options: { cwd: "/work/session-a" },
})) {
  console.log(message);
}
```

The mobile app talks to his server, and his server drives the agent.